A contracts attorney has just traced the renewal clause through a cloud vendor's agreement and three amendments. Her business team now needs the gist, and she suspects the amended deal should be checked against her team's standard positions.

The amendment-history skill in the commercial-legal plugin of Anthropic's claude-for-legal repository tells Claude to offer three follow-ups after its output:

- "Want me to trace another provision?"
- "Want a full playbook review of the current agreement as amended?" This routes to the vendor-agreement-review skill.
- "Want a stakeholder summary of the key changes?" This routes to the stakeholder-summary skill.

The second offer fits her check against the playbook, the team's own positions that the plugin learns in its cold-start interview. The third fits the business team's request.